**Nested inline tables in toml 0.10.2**

Nested inline tables come out of Python toml 0.10.2 as invalid TOML, with a newline inside the inline table:

```
t = { a = { x = 1 }\n, b = 2 }
```

The run1-toml difference report in Anthropic's `code-migration-kit-with-claude-code` repository found that Translation A, the rulebook-guided TypeScript port, carried this over 1:1, whereas `dumpInlineTable` in Translation B, the scratch port, emitted valid TOML. The verdict was "rulebook right" under rulebook section S0's posture of "translating, not improving": port bug-for-bug first and fix after parity (Amendment 1). The report also noted that B's output is what the library should do.